**Do existing MCP clients break when icon metadata appears?**

They do not. A Model Context Protocol (MCP) client that pays no attention to icon or website metadata carries on with its existing behavior, and implementations that never supply that metadata stay fully compatible. The reason is that neither field is required: the proposal SEP-973, created 2025-07-15, made both `icons` (display images) and `websiteUrl` (a link to the implementation's website) optional.